`ant auth login` is not used on every platform during Claude Managed Agents setup. On Claude Platform on AWS, setting `AWS_REGION` and `ANTHROPIC_AWS_WORKSPACE_ID` takes its place. On Claude Models on Google Cloud (Anthropic managed), a platform-specific setup with the latest `ant` replaces it. File-based setup expects version 2.18.0 or newer:

```sh
ant --version
```

The SDK alternative is a run-once script that calls `environments.create()`, then `agents.create()`, and saves the IDs.